**Last week my Common Room watchlist ended with a count of accounts that hadn't changed, and this week that line is gone. Did something break?**

Probably not. The report template in the watchlist skill of the Common Room plugin (anthropics/knowledge-work-plugins) ends with a "No change" line giving the number of accounts and the number of champions with no change. The skill tells Claude to omit that line when any query hit the 50-row cap. Each query fetches at most the top 50 rows, and once one reaches that limit, the unchanged count can't be worked out. When more rows match than were fetched, Claude is told to say how many were left out and offer to narrow the watchlist.